A newly hired product manager, Tobias, has been copying long Slack conversations into a separate window to get them written up, then pasting the result back for his colleagues. He wonders whether there is a form or a dashboard where such requests are supposed to go.

With Claude Tag, the request is an ordinary Slack message. Tobias posts an `@Claude` message in the thread or channel that he wants turned into an artifact, which is a generated document, page, chart or file for the team to use. Claude reads the discussion and posts its progress in that thread, and the draft lands there too. For example, in the thread about a pricing change he writes:

```text
@Claude turn this thread into a one-page decision doc: what we decided, the options we rejected, and why.
```

His colleagues can then read the draft next to the conversation that produced it.